**What to write down for each MCP tool**

Every MCP tool, meaning each tool that an MCP server offers Claude, should come with four pieces of written information from its developer: what the tool does, when to use it, what it can't do, and which values each input expects. Claude never sees the tool's code, so these statements save it from guessing. For a room-booking tool, that includes noting that equipment isn't checked and that the hour input runs on a 24-hour clock.